A database administrator at an insurance broker runs Snowflake, and he has been handed example SQL before that was written for a different warehouse. He asks what bar the examples must meet in the analysis skill Claude is building for his team.

The data-context-extractor skill, in the data plugin of Anthropic's anthropics/knowledge-work-plugins repository, has a Quality Checklist to verify before a generated skill is delivered. It requires at least 2-3 sample queries per domain, and it requires that the SQL use correct dialect syntax. A dialect is a warehouse's own variety of SQL, and the skill's schema exploration examples show how dialects differ:

```sql
-- BigQuery: List datasets
SELECT schema_name FROM INFORMATION_SCHEMA.SCHEMATA

-- Snowflake: List schemas
SHOW SCHEMAS IN DATABASE my_database
```

His skill should therefore carry at least 2-3 sample queries for each domain, written in Snowflake syntax.